`anthropic-beta: skills-2025-10-02` is the header that keeps Claude API Skills requests on the beta response shapes. The Skills API, which manages Agent Skills and their versions, is out of beta and needs no beta header. Migration is optional, since requests that send the header keep working. To migrate, drop the header from requests and switch SDK calls to the non-beta namespace:

| SDK | Before | After |
| --- | --- | --- |
| Python, TypeScript, Ruby | `client.beta.skills` | `client.skills` |
| C#, Go | `client.Beta.Skills` | `client.Skills` |
| Java, Rust | `client.beta().skills()` | `client.skills()` |
| PHP | `$client->beta->skills` | `$client->skills` |